Async tools are the Claude API's way of handling a custom tool that takes a long time to run. The application replies to the tool call immediately instead of holding its reply until execution ends. Claude then carries on with its work while the tool is still running. As a latency lever for agent loops, async tools belong with the other remedies for slow tools, such as caching repeated lookups and adding timeouts.